login-styling is a skill in the Xsolla AI Toolkit, a plugin in the Claude marketplace on claude.com. It applies a custom visual style, theme or brand to the Xsolla Login widget, identified as Login Widget 2.0 (`@xsolla/login-sdk`). The screens involved are sign-in, sign-up and password reset. According to the skill's description, its primary path is API-based.